"Check my coverage," "show open SonarQube findings," and "analyze my code for issues" are examples of plain-language prompts that a user can give once setup is finished. For checking quality gates there is also a slash command:

```
/sonarqube:quality-gate
```

Both styles of request, natural prompts and slash commands, are ways of using SonarSource's SonarQube plugin from the Claude plugin marketplace.